Lucía maintains a mobile app's repository and wants Anthropic access granted only when code is pushed to the main branch of that one repository, never from feature branches or other projects.

A federation rule, created through the Claude API's beta endpoint `POST /v1/organizations/federation_rules`, mints access tokens only for verified JWTs that satisfy its `match` conditions. Listing required values under `match.claims` expresses her restriction:

```json
"match": {
  "claims": {
    "event_name": "push",
    "ref": "refs/heads/main",
    "repository_id": "123456789",
    "repository_owner_id": "987654321"
  }
}
```

All four values are strings, so the numeric-looking IDs stay in quotes. Lucía substitutes her own repository and owner IDs. Every populated matcher field must pass. On well-known shared issuers (GitHub Actions, GitLab, Buildkite, Terraform Cloud, Google), a rule must also constrain tenant identity through an identity-bearing claim, a tenant-pinning subject prefix, or a CEL condition referencing such a claim.